**Q: How can I stop a runner after half an hour of inactivity, and does the user lose anything?**

Have your `spawn-runner` hook, the script that starts on-demand runners in a Claude Code self-hosted environment (public beta, Team and Enterprise plans), pass this flag to every runner it starts:

```bash
--release-idle-session-min 30
```

After 30 idle minutes, the runner releases its session and exits with status 0. The session isn't over: it resumes when its user sends the next message. However, any work the session hadn't pushed is gone. If a session left processes running, you can hold the session for them.